An organization that wants Zero Data Retention with its own bucket for its own use on Claude Platform begins in the Claude Console. If the offering is missing from the Programs page (platform.claude.com/settings/programs), the organization submits an application. Anthropic's confirmation of eligibility comes next, then acceptance of the terms from Programs by an Organization Admin, then configuration using the setup guide for the organization's platform. The entry to look for is **Enterprise Frontier Safeguards**, or EFS, which is in beta.